**Import cookies… in the built-in browser's menu**

**Import cookies…** is the item in the built-in browser pane's menu that copies cookies from another browser into Claude Desktop on third-party (3P). It depends on version 20.12914.0 or later and on an admin setting `builtinBrowserDataImportEnabled` to `true`. The user chooses the browser and the websites. At first every website is selected, banks and email included. An import from Chrome, Edge, or Brave also copies the websites' local storage, because some sites keep sign-ins there. On Windows, Firefox is the only browser whose cookies can be imported.